# Workiom vibe apps and the Workiom plugin for Claude

The Claude marketplace lists a plugin called Workiom, at claude.com/marketplace/plugins/workiom. Its purpose is to build and publish what Workiom calls "vibe apps". The listing defines these as "self-contained pages that run inside a Workiom workspace and read and write its lists using the viewer's own session."

That definition has three parts. The first is location: a vibe app runs inside a Workiom workspace. The second is data: the app works with the lists of that workspace, and it can write to them as well as read them. The third is access: those reads and writes go through the session of the person who is viewing the app.

The plugin is made of two components:

- **Workiom**, a connector that connects to `mcp.workiom.com`.
- **`workiom-vibe-apps`**, the component that generates the vibe apps.

The description of `workiom-vibe-apps` is more exact about what gets produced. A vibe app is a self-contained static web app. It may be a single page or it may have several, and any assets that the pages need are part of it. It runs inside a Workiom tenant at an address of this form:

```
{tenant}.workiom.com/vibe/{appId}/
```

In that pattern, `{tenant}` stands for the Workiom tenant and `{appId}` stands for the identifier of the app. The connector's address, `mcp.workiom.com`, is a separate host name from the tenant address at which a vibe app runs.